Opening a second office means Aisha, an IT manager at an insurance broker, has to set up a new working group for its support staff in Zoom, correct the details of an existing group and retire an old one. The Zoom Contact Center API calls these groups teams. The Zoom plugin in Anthropic's knowledge-work-plugins repository lists the basic calls in its endpoint inventory.

```
GET    /contact_center/teams           listTeams
POST   /contact_center/teams           CreateTeam
GET    /contact_center/teams/{teamId}  getTeamDetail
PATCH  /contact_center/teams/{teamId}  Updateateam
DELETE /contact_center/teams/{teamId}  deleteTeam
```

Aisha creates the new team with POST on the collection path, where GET would list all teams. The other jobs target a single team by ID: GET reads it, PATCH applies her correction and DELETE removes the retired one. Each path follows the base URL `https://api.zoom.us/v2`.